**I'm putting together a cost estimate for our team, and so far all I have for Claude Mythos 5 is $10 in and $50 out per million tokens. We plan to batch some jobs and cache prompts too. Is there one place that has all the numbers?**

Yes. The Claude Platform Pricing page at https://platform.claude.com/docs/en/about-claude/pricing carries the full price list, and it includes batch discounts and prompt caching rates.

For Claude Mythos 5, the Batch API takes 50% off input and output. A 5-minute cache write costs $12.50 per million tokens, a 1-hour cache write costs $20, and a cache read costs $1. Cache read rates differ by model, so check the Pricing page for each model in your estimate instead of reusing the Mythos 5 figure.